**EFS setup on Claude Platform: what are the steps, and can I figure it out as I go?**

Plan before you click anything, because some choices in Enterprise Frontier Safeguards (EFS, in beta) can't be undone. A customer-managed encryption key, for example, is permanent once attached.

The work happens in the Claude Console and has five parts:

1. Get access.
2. Add cloud resources, meaning your storage buckets and encryption keys.
3. Turn on EFS for a workspace.
4. Set a policy for new workspaces. This part is optional.
5. Check your setup.

Planning starts with deciding which workspaces will use EFS, then checking which steps are reversible and what else each one changes.